Whether the Claude Compliance API can filter cloud-run sessions by project depends on the kind of project. IDs from the new projects experience work; a classic project's ID draws this 400 `invalid_request_error` from `GET /v1/compliance/apps/sessions/remote`:

```text
project_ids[] does not take this kind of project yet. Each session names its project in claude_project_id.
```

For a classic project, the matching moves to the client: request the remote session list with no `project_ids[]` and keep the sessions whose `claude_project_id` matches. The result can be incomplete, because the unfiltered list leaves out some sessions.